`jwks_polling_disabled_at` on a Claude API federation issuer (beta) is set when Anthropic's JWKS (JSON Web Key Set) poller has paused polling for that issuer after repeated fetch failures. Fix the upstream JWKS endpoint first, then re-enable polling by sending the body below to the issuer update endpoint (POST). A Console session may be needed if the issuer backs a rule with any scope other than `workspace:developer` or `workspace:inference`.

```json
{ "jwks_polling_disabled": false }
```